**Decision guide: count ahead with `count_tokens`, or read `usage` afterward?**

A developer on the Claude API has two places to learn token numbers. The token counting endpoint, `messages/count_tokens`, reports input tokens before a message is sent. The Messages API reports the tokens used in the `usage` object of its response. The tools in the request decide which one applies.

**Your request has only client tools.** Count ahead. Pass the tool definitions in a `tools` list, each with `name`, `description` and `input_schema`, together with `model` and `messages`. In the Python SDK the method is `client.messages.count_tokens`. As a sense of scale, one `get_weather` definition with a single `location` parameter plus the question "What's the weather like in San Francisco?" counts as 403 input tokens on `claude-opus-5-6`.

**Your request includes the advisor tool.** Counting ahead works, because the advisor tool is the only server tool that the endpoint supports. The result has a limited scope: it covers the executor's first sampling call and nothing beyond that.

**Your request includes any other server tool.** Web search, web fetch, code execution, tool search and the remaining server tools cause the counting endpoint to return an `invalid_request_error`. Create the message through the Messages API, which accepts these tools, and take the numbers from `usage`.

**Your request uses the MCP connector.** The counting endpoint answers with an `invalid_request_error` here too. For requests that use MCP servers, the `usage` object in the Messages API response is again where the token figures appear.